**I'm auditing plugin versions in our Claude Enterprise organization. Some show a `manifest_version` that doesn't match plugin.json, and older ones show none at all. What explains that?**

There are two likely causes in the Claude Plugins API's `PluginVersion` object.

A mismatch can happen with a synchronized plugin, one that gets its versions from a repository. For these, the `version` in the plugin's `marketplace.json` entry can take the place of the manifest's own `version`, so compare against that entry.

The missing values are explained by age. claude.ai began recording this field in August 2026, and `manifest_version` is null for any version stored before then. It's also null when the version string fails normalization, as `"latest"` does.